**The upgrade hold sets the deadline for the sandbox move**

Self-hosted Claude Managed Agents sandboxes need to reach `v1beta1` while Google Kubernetes Engine (GKE) is kept from upgrading automatically, so the end of that hold is the deadline for the work. GKE calls the hold a maintenance exclusion. On 1.37, or on a 1.36 patch older than 1.36.3-gke.1767000, the hold has a length that GKE limits, and its name is `no_upgrades`. A cluster on 1.35, or on a 1.36 patch from 1.36.3-gke.1767000, uses `no_minor_upgrades` instead.